A Claude Managed Agents run took longer than expected, and a tool is the suspect. In the Console session viewer (Developers and Admins only), the Inspector side panel gives median duration, failures and call counts for each configured tool, with a jump to any call, under its **Tools** tab. If the raw JSON of events in server order is needed next, that is under **Events**. Messages that streamed while the page was open can be examined there in the view named **Deltas**.